**Get Skill Version with curl on the Claude API**

Get Skill Version, part of the beta Skills API, is called on the Claude API at the host `api.anthropic.com`. The curl command puts the skill ID and the version in the URL, sets `anthropic-version` to `2026-10-21`, and passes the API key as a bearer token in the `Authorization` header.

```bash
curl https://api.anthropic.com/v1/skills/$SKILL_ID/versions/$VERSION \
    -H 'anthropic-version: 2026-10-21' \
    -H "Authorization: Bearer $ANTHROPIC_API_KEY"
```